A Claude Managed Agents session event stream, opened in the TypeScript SDK with `client.beta.sessions.events.stream(session.id)`, is not guaranteed to last for the whole turn. It can fail, and it can also end with no error while the turn is still in progress. The client must reconnect until it reads the status event that ends the turn, such as `session.status_terminated`, or `session.status_idle` with a `stop_reason.type` other than `requires_action`.